The cross-reference rule of the comps-analysis skill, in the market-researcher plugin of Anthropic's financial-services GitHub repository, is marked critical. It states that valuation multiples in a comparable company spreadsheet must reference the operating metrics section, and that the same raw data must never be input twice. The skill's example uses a single cell: if revenue is in `C7`, the formula for EV/Revenue (Enterprise Value divided by revenue) should reference `C7`.